**Which tunnel hostname goes where in the protected-resource file?**

*Newbie here. I have two tunnel routes, `docs` for the MCP server and `auth` for sign-in. Doing split metadata in Claude Enterprise, and I can't tell which one belongs in `authorization_servers`.*

The `auth` one. In the MCP server's `/.well-known/oauth-protected-resource` document, `authorization_servers` points at the same tunnel hostname that the authorization server's edited metadata uses for `issuer`. Here is an excerpt for your two routes:

```json
{
  "resource": "https://docs.abc123.tunnel.anthropic.com/mcp",
  "authorization_servers": ["https://auth.abc123.tunnel.anthropic.com"]
}
```

In this example the `docs` hostname appears in `resource`. Copy the new `issuer` into `authorization_servers` exactly. If it has a path, such as `/realms/example`, include the path.